The Terraform provider takes the built-in toolset of Claude Managed Agents (beta) in the `tools` argument of an `anthropic_beta_agent` resource. In this HCL form, `agent_toolset_20260401` is a key rather than the value of a `type` field, and each tool, such as `bash`, is a key rather than the value of a `name` field. The following turns all tools off through `default_config` and then enables `bash` alone:

```hcl
tools = [
  {
    agent_toolset_20260401 = {
      default_config = { enabled = false }
      configs = [
        { bash = { enabled = true } },
      ]
    }
  },
]
```